**Line-by-line reading of a server-side fallback request (Anthropic Python SDK)**

```python
response = client.beta.messages.create(                 # 1
    model="claude-fable-5-2",                           # 2
    max_tokens=16000,
    betas=["server-side-fallback-2026-07-01"],          # 3
    fallbacks=[{"model": "claude-opus-4-8"}],           # 4
    messages=[{"role": "user", "content": "Review this lab protocol"}],
)
for block in response.content:                          # 5
    if block.type == "fallback":
        print(f"{block.from_.model} declined; {block.to.model} continued")
```

**1.** Refusal fallbacks on the Claude API are in beta, so the call goes through `client.beta.messages`.

**2.** Claude Fable 5.2 is the model that tries first. Code written for it should carry a fallback as its default setup.

**3.** This flag enables the feature. The list form of `fallbacks` also accepts `server-side-fallback-2026-06-01`; any other `server-side-fallback-*` value returns a 400.

**4.** The value is a list of objects, each with a `model` key, and not a list of strings. If Claude Fable 5.2 issues a policy decline, the API itself runs the unchanged request on `claude-opus-4-8`. The application makes one call and sends nothing a second time.

**5.** A `fallback` content block marks a switch point. The response contains one for each model that ran and declined during this turn. The declining side is under `from_`, with a trailing underscore, and the continuing side is under `to`. Sticky turns include no such block, so a loop that prints nothing does not prove that Claude Fable 5.2 answered.

The parameter is refused by the Batches API, unavailable on Amazon Bedrock, Vertex AI and Microsoft Foundry, and not listed for Claude Platform on AWS. The client-side `BetaRefusalFallbackMiddleware` is the substitute on those four platforms.